**I'm new to Zoom's APIs and want my app to send a chat message at the user level. Which endpoint do I call?**

Use the Zoom Team Chat API. According to the API reference in the team-chat skill of the Zoom plugin, a partner-built Claude plugin in Anthropic's knowledge-work-plugins repository, the Team Chat API is the user-level API, and a message is sent with this request:

```
POST /v2/chat/users/me/messages
```

That reference lists a different endpoint, `POST /v2/im/chat/messages`, for the bot-level Chatbot API, so take care not to mix the two. The plugin's file gives only the method and path for sending a message. It describes itself as intentionally lightweight and says to prefer Zoom's official REST reference for the authoritative schema.